Told that "similar jobs were profitable", a cost estimator immediately asks which jobs, and from when. Material prices have moved since some of them shipped.

The `customer-inquiry-intake` skill in Anthropic's Claude for Manufacturing plugin anticipates that question. Its bid/no-bid recommendation uses actual cost on comparables, meaning similar prior jobs drawn from closed work orders in the plant's ERP. The skill tells Claude to cite the specific work orders, give their dates, state what made each one comparable, and note how old they are.

Age is called out because, in the skill's words, "a comparable from two years ago was priced in a different material market". The estimator should weigh such a job accordingly, and he can do that only when the date and the basis for the comparison are in front of him.